**Q: Before I try the Clinical Trial Protocol skill from anthropics/healthcare, I want my setup ready. A colleague said it needs some Python libraries plus outside search tools. Is she right?**

She is. The Clinical Trial Protocol skill, a Claude Code skill in the Claude for Healthcare plugin, lists three requirements. The first is a pair of Python packages, `scipy` and `numpy`, which it uses for sample size calculations. The second is the ClinicalTrials.gov MCP server, which it uses to search for similar trials. The third is WebSearch, which it uses to find FDA guidance documents. Complete installation and usage instructions are in the skill's `SKILL.md` file.